**`user_profile_id` consistency and thinking blocks (Python SDK)**

`user_profile_id` in Anthropic's Python SDK attributes a Messages request to an end customer. When the ID belongs to a `passthrough` profile, the access type for a company that buys API access from you, repeat it on every turn of the conversation:

```python
message = client.messages.create(
    model="claude-opus-5-6",
    max_tokens=1024,
    messages=[{"role": "user", "content": "Hello, Claude"}],
    user_profile_id=profile_id,
)
```

Changing between that ID and a different one, or none, lets the Claude API drop earlier thinking blocks, just as it treats blocks from another account. `claude-opus-5-6` then replies without that reasoning.